To test his weather-lookup MCP server, Tomás has written a small wrapper script. It changes into the project folder, exports an API key and a region, and only then starts the server. He edits the script whenever he wants to try another region.

The MCP Inspector can set both things at launch, which removes the need for the wrapper. When it works with a stdio server, which is a process that the Inspector spawns, the `-e` flag gives that process an environment variable, and the `--cwd` flag gives it a working directory. Tomás can repeat `-e` once for each variable:

```bash
mcp-inspector -e API_KEY=abc123 -e REGION=us-east-1 --cwd ~/projects/my-server \
  node build/index.js
```

With this command, the spawned `node build/index.js` process receives `API_KEY` and `REGION` and runs in `~/projects/my-server`. Trying a different region means changing the value after `REGION=` on the command line.